**Q: The old provider is disconnected from our Claude and Console organizations. How do I bring in the new one, and how do I check people landed in the right groups?**

Follow the regular single sign-on (SSO) setup steps for the new identity provider (IdP), then configure provisioning with either JIT or SCIM, the two automatic provisioning options. Enable group mappings if you need them. The goal is for all users to be assigned in the new IdP with the correct groups for all connected Claude and/or Claude Console organizations.

If you use SCIM, click "Manage SCIM" after setup to see which users have synced to the directory and to confirm they're associated with the correct groups. Users' SSO and SCIM email attributes must exactly match the previous IdP's, or duplicate accounts are provisioned.